**Users connect to different URLs (Connectors Directory developer portal)**

**Users connect to different URLs** is a setting in the Connection step of the developer portal at claude.ai/directory/manage, where authors submit remote MCP servers and MCP Apps to Claude's Connectors Directory. It offers two options, **Multiple URLs** and **URL pattern**. Choosing either one adds a publishing condition: the listing can be published only once it has the **Verified** label. Each option also restricts authentication. With **URL pattern**, Anthropic-held client credentials can't be used, and with **Multiple URLs**, a custom connection can't be used.